**Q: To keep the model aware of the date, I append it to a tool description on every request. The tool names never change, so preserved thinking should be fine?**

Stable names are not enough. On models with preserved thinking, such as Claude Mythos 5.1, the Claude API checks that `tools` still matches what each `thinking` block recorded. It treats the array as a set keyed by tool name, so array order is irrelevant and a field left at its default is harmless. The definition under each name is still compared, and a changed description is a mismatch. The request-diffing script `prefix_diff.py` reports it this way:

```text
tools: lookup_order description changed at char 23: "...order by id." -> "...order by id. Today is 2026-09-02."
```

Keep descriptions static for the whole conversation.